Counting what Claude produced in a claude.ai chat from a single field gives a total that may be too low. In the Claude Compliance API, available to Claude Enterprise organizations, a Research report may exist only as text inside the message's `content`. A code artifact, with an ID starting `cart_`, comes from a different endpoint, List code artifacts. The field with these omissions is `artifacts`: it never includes code artifacts and sometimes lacks the report from Claude's Research feature.